**User profiles and Safety Cases API message reads, by platform**

User profiles can lead to a lasting 404 on a message read (a request to read a flagged message), in ways that vary by platform. On Claude Platform, the message was sent with a user profile and your credential can't read such messages, or the `anthropic-user-profile-id` header doesn't match the message. On Claude Platform on AWS or Claude Models on Google Cloud (Anthropic managed), sending the message with a user profile is a possible cause by itself.